The `ask_caisey` tool, as described in `ask-caisey.md` in the Claude for Financial Advisors plugin, sends a question to CAISey, the assistant of CAIS. According to that file, each call opens or continues a thread in the signed-in advisor's own CAISey history, and nothing in that history marks the thread as sent by Claude. The file therefore has every question read the way the advisor would ask it.